Every resource in Tomás's project seems to speak its own language. He is a software engineer supporting a chemistry team, and he must connect a language model to prediction models, reference datasets, web APIs and analysis packages. Writing separate glue for each one looks like months of work.

ToolUniverse, available as a plugin in the Claude marketplace, addresses this kind of problem. According to its listing, ToolUniverse standardizes how large language models (LLMs) interact with tools. The listing says it integrates more than 600 resources of four kinds: machine learning models, datasets, APIs and scientific packages. It names three purposes for them: data analysis, knowledge retrieval and experimental design. Those four kinds match the categories on Tomás's list, and the standardized interaction is the part that bears on his integration work. The ToolUniverse page in the marketplace offers an "Add to Claude" option.